Someone with a use case or constraint to record about organizing Model Context Protocol (MCP) Tools, Resources, Prompts or Tasks, an approach to test and evaluate, or a reference implementation or experimental finding to place in a shared repository is doing work that one group covers. Those activities are called requirements gathering, pattern exploration and proof of concepts, and together they form the scope of the MCP Progressive Disclosure Working Group.